# Side by side: an inline tool handler and a background one

Async tools, part of the Claude Managed Agents beta (header `managed-agents-2026-04-01`), let one session deal with a slow custom tool and a second request together. Whether a Python client benefits depends on how its event loop handles the call. Both versions below rely on `deploy(call_id, tool_input)`, a function that runs the deployment and then sends the result event, and on this helper:

```python
def send_message(text):
    client.beta.sessions.events.send(
        session_id,
        events=[{"type": "user.message", "content": [{"type": "text", "text": text}]}],
    )
```

The same helper already delivered the opening request, "Deploy main to staging."

**Version A, inline**

```python
case "agent.custom_tool_use" if event.name == "deploy":
    deploy(event.id, event.input)
    send_message("While that runs, draft the release note.")
```

Python doesn't reach the last line until `deploy` returns. The request for the release note leaves after the deploy has finished, which defeats its purpose.

**Version B, background**

```python
case "agent.custom_tool_use" if event.name == "deploy":
    threading.Thread(target=deploy, args=(event.id, event.input)).start()
    send_message("While that runs, draft the release note.")
```

Here the thread owns both the execution and the result, while the main loop sends the follow-up and goes on reading. The user can get the draft without waiting for the deploy to end.

**What the versions share.** The tool's definition (`"type": "custom"`, `name`, `description`, `input_schema`) is identical, since async tools require no change to it. They are turned on when the session is created. Neither version checks the call's permission outcome, so both are limited to tools on `always_allow`.

**Seeing the difference.** Version B doesn't guarantee an order. The agent's messages change in wording and sequence between runs, and a stand-in tool that sleeps 2 seconds may be done before the draft exists. Lengthen the sleep to 60 seconds and start a new session so that the draft has time to arrive first.